**Q: I assumed the Deal Desk solution gets session events to the browser with nothing but `events.stream`. Is that the whole picture?**

Not quite. The Deal Desk solution, the finished reference app for the Claude Managed Agents workshop in anthropics/cwc-workshops, combines two calls in `app/api/stream/[id]/route.ts`: `sessions.events.list` and `events.stream`. The route delivers the result to the UI as server-sent events (SSE), a way for a server to push a stream of events to a browser. Supporting code sits in a separate file, `lib/sse.ts`, which provides the SSE encoder, the deduplication of events and the error-event bridge.